**I'm new to Claude's Usage and Cost Analytics API, and nearly everything inside `group` comes back null. Did I break something?**

Nothing is broken. In this beta API, the `group` object on each row lists every dimension (the attributes you can break results down by), and each one stays `null` until you name it in `group_by[]`. If you group only by `model`, fields such as `workspace_id` and `service_tier` are `null`. You can put up to five dimensions in `group_by[]`.

A second kind of null appears even after grouping: a row that has no value for a grouped dimension shows `null` there. Code execution usage, for example, has `model: null` even when you group by `model`.